Support staff at a home-brewing supply shop tag a ticket whenever the shop's Claude-based chat helper gives a confusing answer about yeast or fermentation times. The developer treats those tickets as chores to close and invents separate questions for testing.

Those tickets are strong candidates for the app's eval, the set of inputs that the app is run on and graded against. Bug reports, support tickets and "this went wrong" examples are often the most valuable inputs, because each one is a case that somebody complained about. They rank second among input sources for a Claude app, after production transcripts or logs and ahead of hand-written or synthesized cases. The practical step, and one that Claude takes in the `/claude-api build-eval` workflow, is to ask whether a channel or tracker collects such reports. For the brewing shop, the tagged ticket queue is that place.